Before adding heat warnings to a dog-walking service, its sole developer wants the smallest Python script that gets Claude to request a weather lookup with schema-valid arguments. Strict tool use on the Claude API does this with one client, one call and one flag:

```python
client = anthropic.Anthropic()

response = client.messages.create(
    model="claude-opus-5-6",
    max_tokens=1024,
    messages=[{"role": "user", "content": "What's the weather like in San Francisco?"}],
    tools=[
        {
            "name": "get_weather",
            "description": "Get the current weather in a given location",
            "strict": True,
            "input_schema": {
                "type": "object",
                "properties": {"location": {"type": "string"}},
                "required": ["location"],
                "additionalProperties": False,
            },
        }
    ],
)
print(response.content)
```

The script creates the client, sends the question to claude-opus-5-6, and passes the tool in `tools`. The `"strict": True` entry in the tool's dictionary turns on schema enforcement. Printing `response.content` shows the tool call, whose input follows the schema when the stop reason is `tool_use`.